WiX Stores Sales & CRO - Automations.app, a plugin in the Claude marketplace, contains ten skills according to its listing. The listing names seven areas that those skills cover: mobile conversion rate optimization (CRO), product pages, checkout drop-off, coupon profitability, spin-to-win and exit-intent popups, embedded signup forms, and email marketing. All of this work is aimed at shops built on Wix Stores.